# How to pick scopes for managing a Zoom Phone SMS campaign

These steps draw on the granular scopes reference in the Zoom plugin for Claude (repository anthropics/knowledge-work-plugins), which lists the OAuth scopes that go with each Zoom API endpoint. Every endpoint below is listed with two variants, one ending in `:admin` and one ending in `:master`.

1. **Find the campaign.** Call "List SMS campaigns" with `phone:read:list_sms_campaigns:admin` or `phone:read:list_sms_campaigns:master`. To open a single campaign, "Get an SMS campaign" has its own scope, `phone:read:sms_campaign:admin` or `phone:read:sms_campaign:master`.
2. **Attach a number.** "Assign a phone number to SMS campaign" is a write action on the resource `sms_campaign_number`, so the scope is `phone:write:sms_campaign_number:admin` or the `:master` form.
3. **Check opt statuses.** The endpoint that lists opt statuses of the numbers assigned to a campaign uses `phone:read:sms_campaign_number_opt_status:admin` or `:master`.
4. **Change opt statuses.** Updating them keeps the resource name and swaps the action, giving `phone:update:sms_campaign_number_opt_status:admin` or `:master`.
5. **Detach a number.** "Unassign a phone number" is a delete action: `phone:delete:sms_campaign_number:admin` or `:master`.

An app that performs all five steps with the `:admin` variants would collect these scopes:

```
phone:read:list_sms_campaigns:admin
phone:read:sms_campaign:admin
phone:write:sms_campaign_number:admin
phone:read:sms_campaign_number_opt_status:admin
phone:update:sms_campaign_number_opt_status:admin
phone:delete:sms_campaign_number:admin
```

The number itself and its opt status are separate resources, so steps 2 and 5 share one resource name while steps 3 and 4 share another.